**Credentials used to archive an agent on Bedrock with curl**

An AWS access key ID, a secret access key and a session token are the credentials in Anthropic's curl example for archiving a Claude Managed Agents agent on Amazon Bedrock through the beta Archive Agent endpoint. The key pair is given as `--user "$AWS_ACCESS_KEY_ID:$AWS_SECRET_ACCESS_KEY"`, and the token is sent in the header `x-amz-security-token: $AWS_SESSION_TOKEN`. Signing is switched on with `--aws-sigv4 "aws:amz:$AWS_REGION:bedrock"`, the curl option for AWS Signature Version 4.